How much room is left? A developer at a used-car-parts dealer asks this while an agent rewrites thousands of catalog descriptions under a spending cap. The current method is to pull the cost every so often and subtract it from the cap on a calculator.

The Claude Console session viewer makes that comparison for Claude Managed Agents (beta) sessions. Open the session from `platform.claude.com/sessions` as a Developer or Admin, then go to the Inspector, a resizable side panel, and choose the **Session** tab. When a budget is set, the tab shows spend against it. A budget's amount is in cents, so `"500"` is $5. The same tab shows cumulative cost over time, which reveals when spending climbed, along with the session's details and metadata.

The Inspector's other four tabs are Events, Tools, Resources, and Threads.